**Missing file diffs in self-hosted runner transcripts**

A transcript from Claude Code's self-hosted runner may have no file diff for a Bash command. The cause is a change in release 2.1.330: the diff is skipped whenever nothing needs it. An operator who wants every diff can turn that back on in managed settings by setting `bashEditDiffEnabled` to true.

```json
{ "bashEditDiffEnabled": true }
```